Prompt caching's release status on Claude Platform is set per API. On the Messages API, where a developer opts in with `cache_control`, the status is Available. On Managed Agents, where caching is always on, the status is Beta. Model coverage does not separate the two, because each of them lists all models as supported for this prefix-reuse feature.